When no vetted research provider is connected, a market topic in an advisor's review prep is written as a plain-English discussion point without any outside source. When one is connected, Claude reads each piece with the provider's own tools rather than fetching the link in its `source_url`. In either case, searches leave out the client's name, accounts, holdings and any other identifying detail. These research rules belong to the `pre-meeting` skill of the Claude for Financial Advisors plugin.